**Q: Huge or excessive headers on MCP requests. Where do I drop them?**

Drop them early in the pipeline. MCP SEP-2243 (created 2026-02-04), the header standardization proposal for the Streamable HTTP transport, says deployments SHOULD reject requests with oversized or excessive headers before doing any Base64 decoding or body parsing. Base64 matters here because the proposal encodes unsafe tool parameter values, such as non-ASCII text, as `=?base64?{value}?=` in `Mcp-Param-{Name}` headers. Rejecting first mitigates denial-of-service risks from crafted payloads. This is a SHOULD-level recommendation and not a MUST. SEP-2243 records the design as it was accepted, and the current MCP specification is the authority on today's requirements.